**Readable advice stopped being possible after a main-model upgrade**

*Been using the Claude API advisor tool (beta) for months with `claude-opus-4-8` advising, and I like reading its notes. Which main models still allow that setup?*

Seven executors (the executor is the request's top-level `model`) accept a plaintext advisor such as `claude-opus-4-8`: `claude-opus-4-8`, `claude-opus-4-7`, `claude-opus-4-6`, `claude-sonnet-5`, `claude-haiku-5-5`, `claude-sonnet-4-6` and `claude-haiku-4-5`.

The remaining executors accept only advisors whose output is encrypted. That group is `claude-opus-5-6`, `claude-opus-5-5`, `claude-opus-5`, `claude-sonnet-5-6`, `claude-sonnet-5-5` and every Fable or Mythos model. With one of these running the request, advice always comes back as `advisor_redacted_result` content, which you can replay but not read, and naming `claude-opus-4-8` in the tool's `model` field returns `400 invalid_request_error`.